Every month, Aiko's chief financial officer asks her the same things about the company's Claude usage: which models the teams lean on and what they cost. As the Claude Enterprise admin, she is tired of rebuilding the analysis from scratch each time.

Smart reports, the Claude Enterprise feature that shows what a team gets done with Claude and what that work costs, also answer custom questions about model usage and cost. Admins can save their questions and custom insights as templates to reuse in future reports. Aiko can write the CFO's questions once, save them as a template along with any custom insights she wants to track, and apply the same template when she runs next month's report.